An on-call engineer wired an alert to fire when the agent's shell commands write error messages. A migration script printed a traceback last night, and the alert stayed silent because it watched the field named after standard error.

In the Claude Agent SDK for Python, the output of the built-in `Bash` tool uses these names differently from a normal process. `stdout` contains the command's output, with stdout and stderr merged into one interleaved stream. `stderr` holds notices that the tool itself adds, not the command's stderr. To catch the script's errors, he has to search `stdout` in `UserMessage.tool_use_result` and treat `stderr` as messages from the tool.

```python
if "Traceback" in result["stdout"]:
    print("The command reported an error")
if result["stderr"]:
    print("Tool notice:", result["stderr"])
```